**Q: So in a hookify rule like block-dangerous-rm, the text under the settings block is what gets displayed when the rule fires, right?**

Yes. In the hookify plugin's example rule `block-dangerous-rm`, from the repository anthropics/claude-plugins-official, the YAML frontmatter at the top holds the settings, and the markdown body below it is the message shown when the pattern `rm\s+-rf` matches. The body reads:

```markdown
⚠️ **Dangerous rm command detected!**

This command could delete important files. Please:
- Verify the path is correct
- Consider using a safer approach
- Make sure you have backups
```

Its heading announces that a dangerous `rm` command was detected, and the next line warns that important files could be deleted. Three requests follow: check that the path is right, think about a safer approach, and confirm that backups exist.